Mei copies her agents' transcripts to an external database that occasionally drops a write. She wonders whether one hiccup loses data, and whether she must write her own retry loop.

Her setup uses `SessionStore` in the Claude Agent SDK for TypeScript, the type behind the `sessionStore` option, which version 0.2.113 added as alpha for mirroring session transcripts to external storage. Version 0.2.119 added built-in retries: `SessionStore.append()` failures are retried up to 3 times with short backoff.

The retries are finite. If they all fail, the batch is dropped and `mirror_error` is emitted, as an `SDKMirrorErrorMessage` with `subtype: 'mirror_error'`. On 0.2.119 or later, Mei can rely on the SDK to retry after a failed write, but she should still watch for `mirror_error`, because it marks a batch that was dropped.